**Q: One coworker says Enterprise Frontier Safeguards is enabled on the Workspaces page, another says Data retention. Who's right?**

Both can be. For Enterprise Frontier Safeguards (EFS, in beta) on Claude Models on Google Cloud (Anthropic managed), always begin with a new workspace at platform.claude.com/settings/workspaces, even if you have others. The Default Workspace can't use EFS.

If the creation form lets you select the **Enterprise Frontier Safeguards** card, finish there: pick the card, your bucket under both storage settings, and your key if you use one. If it doesn't, create the workspace, make those choices on the Data retention page, and save once at the end. The exception is an organization with Legacy Zero Data Retention (ZDR), which shouldn't create the workspace without the card.